Aisha is building an internal dashboard, and the panel for the memory reorganization job shows only the word "running." Her teammates want to see what the job is looking at and what it is writing.

The job is a dream, started in the Claude API with `POST /v1/dreams` to read a memory store and past sessions and write a reorganized store. A dream is itself run by a session, and the dream object's `session_id` field gives that session's ID (`sesn_...`). Streaming that session's events lets the dashboard follow what the dream reads and writes. The field is `null` if the session hasn't started, so Aisha's code should check for a value before it opens the stream. It is separate from `session_ids`, which names the past sessions used as input. The endpoint is in beta (`anthropic-beta: dreaming-2026-04-21`), and the Dreams API is in research preview.